Diego runs his Model Context Protocol (MCP) server locally with debug messages printed to the terminal, and next month he plans to let colleagues reach it over the network. He wants to know what to watch in each setup.

The quality checklist in the mcp-builder skill's Node/TypeScript SDK v2 guide (anthropics/skills) has one rule per transport. In a stdio server, nothing should write to stdout, because stdout carries the protocol. The guide's example logs to stderr instead:

```typescript
serveStdio(createServer);
console.error("example-mcp-server running on stdio"); // stderr: stdout carries the protocol
```

HTTP servers should keep Host/Origin validation, and they should add bearer auth when exposed beyond localhost. Diego therefore moves his debug output to `console.error` now. When colleagues start connecting from other machines, he leaves Host/Origin validation in place and adds bearer auth.